Metrics for a meal-delivery support chat show an odd loop in a few conversations: a small request fails with a 404, the whole history is sent, and the next turn repeats both steps.

The chat runs on the SDK helper for message threads, the Claude API's beta feature for holding a conversation on the server. On `thread_not_found` the helper replays the full conversation. When the continue request right after a replay returns `thread_not_found` again, the conversation is one the API can't store, and by default the helper replays it in full on every turn. A helper created with `continue_unthreaded` instead sends that turn and all later ones without `thread`. In Python (`anthropic` 2.2.0 or later):

```python
thread = client.beta.messages.thread(
    model="claude-opus-5-6",
    max_tokens=16000,
    unsupported_request_behavior="continue_unthreaded",
)
```

The same setting covers `thread_unsupported_request` errors.